# Lab exercise: prove that an EFS setup works

**Goal.** Confirm that Enterprise Frontier Safeguards (EFS) is set up correctly before the platform's first EFS customer sends real Claude requests.

**Part 1: choose the check.** Answer two questions about the bucket.

- Does the customer hold it? If so, use the check for a linked workspace and skip the rest of this exercise.
- Does your platform hold it, with another workspace already sending data there? If so, follow "Check your setup" in the EFS setup guide instead.

Otherwise your platform holds the bucket and no other workspace sends data to it, so carry on.

**Part 2: send test requests.** Route them through the workspace with EFS on, and include the customer's user profile ID. Keep the content harmless. A prompt such as "List three primary colors" will do. Anthropic attributes these requests to the customer whose ID they carry, even though your team wrote them.

**Part 3: observe.** Look in the bucket for new objects under either `slab/` or `safeguards-data/slab/`, and record when the first one appears.

**Part 4: interpret the result.**

| Observation | Meaning | Next move |
| --- | --- | --- |
| New objects appear | The setup works | Wait 10 minutes after the first new object, then send real traffic |
| No new objects | The setup isn't confirmed | Follow the checks for an Amazon S3 bucket or a Cloud Storage bucket |

**Self-check.** You send tests at 09:00 and the first new object appears at 09:04. When can real traffic begin? The answer is 09:14, because the wait counts from the first new object rather than from the first test request.